If Claude Code exits during first-run setup without ever reaching the sign-in step, it may have been unable to contact one of the two hosts it probes first. Both `platform.claude.com` and `api.anthropic.com` have to respond, and one failed probe is enough to stop setup. The output gives a reason such as `Failed to connect to api.anthropic.com: ECONNREFUSED` beneath the heading `Unable to connect to Anthropic services`.